Marcus markets a furniture brand, and his creator sent a photo taken sitting down. One shot of the ad needs her on her feet in the same room. He asks whether a change to the whole body means starting over with a new picture.

Usually not, according to the QuickDesign skill, which guides Claude in prompting the `nano-banana-2` image model. An edit-style prompt, which modifies the uploaded photo (`@Image1`) rather than producing a fresh frame, usually still handles a complete pose change:

```
Edit @Image1 to change her pose from sitting to standing in the same room
```

The fallback is compose-style, where the model renders a new image inspired by the reference. The skill reserves it for a pose change so dramatic that preserving the original pixels is not possible anyway. Short of that point, editing keeps the phone-selfie look that a creator-style (UGC) ad needs.